To reset all users' token counts in Claude Desktop at 00:00 UTC on the first day of each month, an administrator first updates devices to version 20.24353.0 or later. Two settings follow: `720` for `inferenceTokenWindowHours` and `monthly` for `inferenceTokenWindowPeriod`. The counts belong to the app's own token limit, which is separate from an LLM gateway's budget. If a Claude apps gateway doesn't recognize `inferenceTokenWindowPeriod`, having the key in its configuration keeps the gateway from starting.